# Style memo: writing `type` in Ruby SDK v2 code for Claude Managed Agents

**Applies to:** Ruby projects on Claude API Ruby SDK v2, which uses API version `2026-10-21`.

Ruby SDK v2 drops the enum modules for required fields that have only one possible value. Constants like `Anthropic::Beta::Sessions::BetaManagedAgentsTextBlock::Type::TEXT` no longer exist, and nearly all of them belonged to Managed Agents classes under `Anthropic::Beta`. Follow these rules.

**Rule 1. Model instances: omit `type:`.** A model instance is an object built with `.new` on an SDK class. The keyword has a default now.

```ruby
block = Anthropic::Beta::Sessions::BetaManagedAgentsTextBlock.new(text: "Hello Claude!")
```

**Rule 2. Hashes: always write `type`.** Requests written as hashes don't change, and each level needs its own key. PHP arrays behave the same way and keep `'type'`.

```ruby
client.beta.sessions.events.send_(
  session.id,
  events: [{type: "user.message", content: [{type: "text", text: "Hello Claude!"}]}]
)
```

**Rule 3. Under Sorbet, never pass a string to `.new`.** The aliases `Type::OrSymbol` and `Type::TaggedSymbol` went away with their modules, and the field is a plain `Symbol`. `OrSymbol` used to admit a `String`, which is why the first line below passed before and fails type-checking now.

```ruby
Anthropic::Beta::Sessions::BetaManagedAgentsTextBlock.new(type: "text", text: "Hi") # rejected
Anthropic::Beta::Sessions::BetaManagedAgentsTextBlock.new(type: :text, text: "Hi")  # accepted
```

Leaving the keyword out, as in Rule 1, also satisfies Sorbet.

**Rule 4. Under RBS, use the literal.** The `type_` alias of each affected class is removed. The field's type is the literal itself, such as `:text`, so update signatures that named the alias.